Expiry dates need tracking for the tokens and certificates behind a Claude Enterprise MCP tunnel, the link between claude.ai and private Model Context Protocol (MCP) servers. An operator drawing up an inventory should list two tokens (one connect token for the tunnel client, one setup token for the setup component), the proxy's server certificate, and the certificate authority (CA) that signs it. Together these make up the tunnel credentials.